"It expires soon anyway, so a lighter key should do," argues an engineer at a print-on-demand poster shop. He has a strong key on the company's certificate authority and wants to relax the settings for the certificate that the proxy of their MCP tunnel on Claude Platform (research preview) presents during inner TLS.

No such discount exists. When a team issues certificates through its own PKI, the CA certificate and the server certificate face an identical floor:

- Key: RSA 2048-bit or larger, or ECDSA P-256 or larger.
- Signature: SHA-256 or stronger.

Either key family is acceptable, and the two certificates need not use the same one: the setup component itself pairs an ECDSA P-256 CA with an RSA 4096-bit server certificate. Each of the two certificates must also be within its validity period, so an expired server certificate fails the requirements just as an expired CA does.